**Q: Before we launch some very long agent jobs on self-hosted Claude Managed Agents, which size caps could kill a session outright?**

Two byte limits can do it, and in both cases the session ends permanently. The first is `limits.max_event_read_bytes`, the most bytes of one thread's events that the server reads into memory. A turn that reads a larger thread ends the session. The second is `limits.max_model_request_bytes`, the most bytes of messages that a single model call can hold. The session ends when the messages still don't fit after the server drops images and PDFs and then summarizes.

The read limit defaults to `0`, which ties it to the container's memory limit, and the request limit defaults to `67108864` (64 MiB). If you move either one off its default, choose a value of at least 1 MiB.